A developer running a voice assistant for hotel front desks sends a throwaway request at app startup so that the first guest doesn't wait on a long system prompt. The first real call is still slow. The startup request omits the thinking and effort settings that the real calls send.

On the Claude API, this startup call is a cache pre-warm: a `max_tokens: 0` request that processes the prompt, writes it to the prompt cache at the `cache_control` breakpoint and generates nothing. Prompt caching is a prefix match on the exact rendered prompt, and both the thinking setting and the effort setting are rendered into that prompt. A pre-warm with different values can therefore write a cache entry that real traffic never hits, and the write is still charged. The fix is to copy the real requests' `thinking` and `effort` values into the pre-warm.